# Runbook: routing Claude API alerts from a Ruby support bot

The bot calls the Claude API through the Anthropic Ruby SDK and reports the class of each failure. All classes below belong to the `Anthropic::Errors` module, and the status classes share the suffix `Error`.

| Reported class | Status | First action |
| --- | --- | --- |
| `BadRequestError` | 400 | Read the message |
| `AuthenticationError` | 401 | Check the credential |
| `PermissionDeniedError` | 403 | Check workspace access |
| `NotFoundError` | 404 | Assign to the bot team |
| `ConflictError` | 409 | Assign to the bot team |
| `ContentTooLargeError` | 413 | Shrink the request |
| `UnprocessableEntityError` | 422 | Assign to the bot team |
| `RateLimitError` | 429 | Inspect `error_code` |
| `GatewayTimeoutError` | 504 | Watch the rate |
| `OverloadedError` | 529 | Watch the rate |

**Billing alerts.** Status 402 has no class. The bot rescues `APIStatusError` and compares `status`:

```ruby
begin
  ask_claude # the bot's own method
rescue Anthropic::Errors::APIStatusError => e
  page_billing if e.status == 402
  raise
end
```

Sibling services do the same with `APIStatusException` and `status` in PHP, and with `AnthropicServiceException` and `statusCode()` in Java.

**Network alerts.** `APITimeoutError` means that the SDK stopped waiting. `APIConnectionError` is wider: it includes that timeout, a failed connection and a connection lost in mid-stream. Rescue the timeout class first if the two alerts must stay separate.

**Reading the fields.** An error's `type` is its category, and its `error_code`, when present, names a single cause. Ruby returns both as symbols, so an alert rule that compares them with a string will not fire. The Java equivalents, `type()` and `errorCode()`, return an `Optional`.